# Questions about a first Cowork project with the project coordinator

The answers assume that your organization deploys Claude Desktop with its own model provider and has turned on the project coordinator. In that setup, a Cowork project has its own chat and has threads in which Claude does the work.

**Why did Claude write before I typed anything?**
In your first project's chat, Claude writes first, unless you write before it does.

**What does that opening message contain?**
That depends on the project. With a goal, files from your computer, or a linked folder, Claude reads the files and then either suggests up to four pieces of work or asks what it needs to know. If the project still has only a name a few seconds later, Claude asks what you'd like to start with.

**Will the suggestions run without me?**
No. Claude starts none of them by itself. Select a suggestion to start a thread on it.

**Can I get suggestions in later projects?**
Yes. In any project, you can ask Claude to suggest what to start.

**Where do I approve what a thread wants to do?**
The thread's card in the project describes what Claude wants to do, and you can answer there. For a few requests the task opens first, since only the task's own card shows everything that you would allow. A request for an artifact that can use your connectors without asking is one of them.

**What happens at a spend limit?**
When you reach a limit that your organization set in its Claude apps gateway, a card in the chat says so. A notice above the message box lets you ask for more.